# Design Review: A Plan for Adding Claude User Profiles

A team that sells a Claude-based writing tool to businesses proposed a plan for user profiles, the opaque per-customer IDs that a platform sends with each request so that Anthropic can tell end customers apart. The review comments follow.

**Proposal: send our existing account numbers as the profile ID.**
This is not currently possible. A request needs the ID that Anthropic returns at the moment the profile is created. Save that ID alongside the customer's record and send it on every request for the customer. The account number still has a place: it can be added to the profile as a reference.

**Proposal: fill each profile with the customer's identifying details.**
None of that is needed. A platform can create and use profiles without sharing identifying information about its end customers, and the ID that Anthropic issues carries no customer details. One category is ruled out entirely: protected health information (PHI) must never be placed in a user profile, because the user profiles API isn't a HIPAA-eligible service.

**Proposal: create extra profiles to see which person at a client company sent a request.**
A company customer gets a single profile. To distinguish individuals inside that company, the team can additionally send an opaque identifier in `metadata.user_id`.

**Proposal: create profiles for our own engineers and support staff.**
Remove this step. Profiles exist for end customers, and the team's own use of Claude requires no user profile.